Naming the main file of an MCPB bundle and setting its minimum host version both happen in nested keys under manifest schema v0.4. The main file's relative path goes inside `server`, as in `"entry_point": "server/index.js"`. The oldest acceptable host is expressed as a semver range in `compatibility.claude_desktop`, such as `">=1.0.0"`. The schema rejects unknown keys, and it defines neither an `entry` field nor a `minHostVersion` field.